Aleph, a plugin that connects Claude to live finance data, lists its tools by name on its Claude Marketplace page. Five of them are these:

```
apply_template
clear_spreadsheet_range
copy_or_move_block
compare_spreadsheet_versions
compare_table_versions
```

The last two are version-comparison tools, one named for spreadsheets and one for tables. The first three are named for applying a template, clearing a range in a spreadsheet, and copying or moving a block.